# Which web fetch version unlocks which parameter

Claude's web fetch tool is versioned through its `type` string, and two optional parameters exist only from a certain version onward.

| Parameter | Earliest version | Default |
|---|---|---|
| `use_cache` | `web_fetch_20260309` | `true` |
| `response_inclusion` | `web_fetch_20260318` | `"full"` |

Because `web_fetch_20260318` is the later version, it accepts both. Microsoft Foundry deployments hosted on Azure support only `web_fetch_20250910` and therefore have neither.

## `use_cache`

The tool caches results, and `use_cache` decides whether a cached copy may be returned. Setting it to `false` forces a fresh fetch:

```json
{"tools": [{"type": "web_fetch_20260309", "name": "web_fetch", "use_cache": false}]}
```

Skipping the cache adds latency. Reserve it for two situations: the user has explicitly asked for fresh content, or the page changes rapidly.

## `response_inclusion`

This parameter matters when Claude fetches from inside code. With dynamic filtering, available on Claude 4.6 and later models and Claude Mythos Preview, Claude writes and runs code that filters fetched content before it enters the context. When a code execution call completes in the same response and has consumed a fetch result, `response_inclusion` determines how that result's blocks show up in the API response.

```json
{"tools": [{"type": "web_fetch_20260318", "name": "web_fetch", "response_inclusion": "excluded"}]}
```

The value `"excluded"` removes those nested pairs, each a `server_tool_use` block with its result block, from the response. It suits agentic workflows with no use for raw page content. Token usage stays the same, since what Claude reads is the code's output and not those blocks. Results of direct fetches and of paused code execution calls are still returned in full.